A customer's chat with a home insurance assistant starts with easy questions and later turns to a tangled claim. The developer raises the top-level effort at that point in the conversation, then sees cache hits drop on the Claude API although the earlier messages are unchanged.

Both the top-level effort and `thinking.type` are part of the prompt that is cached. Changing either one can make the cached content stop matching, so both should stay the same for the whole conversation.

The assistant can still adjust effort when a harder question comes up. Per-message effort is the way to change effort partway through a conversation and keep the cache. The developer picks `thinking.type` and the top-level effort once, at the start of the chat, and uses per-message effort when the claim question arrives.